**Q: I'm new to this. My agent uses an MCP server, and its Claude Managed Agents deployment stopped running on schedule with `mcp_egress_blocked_error`. Is the server down?**

The error points to a network rule, not to the server's health. In the Claude Managed Agents beta, `mcp_egress_blocked_error` in `paused_reason.error.type` means that an MCP (Model Context Protocol) server host used by the deployment's agent is blocked by the environment's network policy.

A scheduled fire recorded a failed run with this error, and that auto-paused the deployment: `status` is `"paused"` and `paused_reason.type` is `"error"`. Two pieces of configuration are involved. The MCP server host comes from the agent, and the network policy belongs to the environment that the deployment names in `environment_id`.